When the app hit an error on a physicist's laptop, the support technician wondered whether anything about it had already been sent off the machine, and what such a message would say. The Claude Science desktop app does this by itself: when it runs into an error, it sends an error report to the error-reporting service Anthropic uses.

The report identifies the error type and where it occurred in Claude Science's own code. It also includes:

- the app version
- the app's runtime version
- the operating system version
- the app's most recent telemetry events (product-usage data)

Each report is redacted on the member's computer before it's sent, and no reports go out on devices where telemetry has been turned off.

The standalone app has closed, with access ended December 16, 2026 (January 8, 2027 for Enterprise). Claude Science is now in Claude.